A Tres Finance commit, the run that collects on-chain data, can succeed and still leave the ledger empty. That happens when transactions are skipped, as they are in balances-only mode. To avoid this result during first-time onboarding, a user who cannot decide between the two modes is pointed to full data collection as the default. The recommendation is part of the tres-data-collection-commit skill, which ships in the TRES Finance plugin for Claude Code.